**Monday morning puzzle: yesterday's sessions still answer, but every new session for the same MCP-enabled agent refuses to be created. How can both be true?**

That split is what Claude Managed Agents (beta) does when an organization admin has turned off the MCP (Model Context Protocol) connector in the Claude Console. Creating a session fails whenever the agent has MCP servers. Sessions created before the change carry on, minus their MCP tools.

You can check this from one of the older sessions. With the connector off, it emits an `mcp_connection_failed_error` for each MCP server at the start of every turn, so an agent with two servers shows two such errors per turn. If you see that pattern, ask your admin about the setting. It doesn't exist on Amazon Bedrock, so this explanation doesn't apply there.